**Q: In my PR to the Anthropic SDK for Ruby I typed out a list of variant names by hand, and the generated code has the same names. I believe that can get flagged unless a test guards it. Correct?**

Correct, under specific conditions. REVIEW.md, the code review instructions in anthropics/anthropic-sdk-ruby, tells reviewers to report such a list as Important when all of these hold:

- It is a hand-written list of fields, variants or names.
- Generated code also carries those fields, variants or names.
- A missed member would cause a bug.
- There is no tripwire test, which is the file's term for the test guarding such a list.

If leaving out one of your variant names would cause a bug, add that test.